Encrypted guidance is unreadable to your code, yet the executor model can still use it later, because the server decrypts it when it comes back. This is why history sent to the Claude Messages API must keep the beta advisor tool's output untouched. Don't edit the `advisor_tool_result` block, whether the advisor model returned `advisor_redacted_result` or readable `advisor_result` content. In the Python SDK, append the complete assistant content from the `client.beta.messages.create` response to your `messages` list:

```python
messages.append({"role": "assistant", "content": response.content})
messages.append({"role": "user", "content": "Now add tests."})
```